**I'm new to Zoom Scribe and setting up the official quickstart. What are the credentials called, and do I need token code in every route?**

Zoom's official `scribe-quickstart` names its credentials `ZOOM_API_KEY` and `ZOOM_API_SECRET`.

Token code does not need to be repeated across routes. The Samples Validation reference in the Scribe skill of the Zoom plugin for Claude, drawing on that sample, finds it practical to keep a single `generateJWT()` helper and inject the bearer token per request. One function produces the token, and each request gets the bearer token attached.